**Our escalation contact changed. I take it I have to sit through the Corporate Legal plugin's whole cold-start interview again?**

You don't. The Corporate Legal plugin in the Claude marketplace includes a component named customize, which offers guided customization of your corporate practice profile. Its listing says that you can "change one thing without re-running the whole cold-start interview", which is the house interview run by the plugin's cold-start-interview component. Escalation contacts are among the settings that customize can adjust, along with risk posture and active modules such as M&A or Board.